The `skills` folder under a self-hosted worker's working directory holds what the agent downloads in Claude Managed Agents (beta): each skill goes to `<workdir>/skills/<name>/`. A skill may ship executables, which the agent can run directly. Both the `ant` CLI worker and the SDK workers keep the executable permissions recorded in the skill bundle as they extract it. Setting those permissions is your job only when you download the skills yourself.